**`docs/deployment.md` in the commerce-agents repository**

`docs/deployment.md` is the guide to running Anthropic's Claude Commerce Agents on other platforms, and it covers GCP Vertex AI, AWS Bedrock, Microsoft Foundry and gateways. Two mechanisms make this possible in the code: the runtimes accept any `anthropic` client through the `client=` argument, and the Agent SDK runtimes pick up the platform from the CLI environment.